Limiting which MCP servers can receive an agent's signed token matters in self-hosted Claude Managed Agents, because possession is enough to impersonate: until the token expires, its holder can act as the agent at the receiver that the token names as its audience. Send tokens only where you trust the MCP server's operator. The control is the `urls` list of URL prefixes, set per audience in the `agent_identity` section of the server's settings file.

```yaml
agent_identity:
  direct:
    audiences:
      - audience: https://mcp-gateway.example.com
        urls:
          - https://mcp-gateway.example.com
```

This excerpt omits the section's `issuer` and `key_file` settings.